**Code review: a disk cleanup script for a Docker Compose host**

The host runs self-hosted Claude Managed Agents on Docker Compose. A teammate proposes this nightly job:

```bash
docker system df -v
docker volume prune --all
```

**The concern behind it is valid.** Each session stores its files in its own `/workspace` volume. These volumes have no size limit and sit on the same disk as the database. If they fill that disk, the database can stop.

**Line 1: keep.** `docker system df -v` reports the size of each volume, which helps when you watch the disk and need to free space as it runs low.

**Line 2: remove.** A sandbox, the environment where the agent runs, stops when its session is idle, and the next sandbox expects the same files. A session between turns is still live. `docker volume prune --all` deletes such sessions' files, so it must never run on this host.

**What to adjust.** Two variables in `.env` control idle time. `CMA_SANDBOX_WORKSPACE_KEEP` sets how long an idle session retains its volume, written in days or hours such as `30d` or `12h`. A shorter value releases idle volumes sooner:

```
CMA_SANDBOX_WORKSPACE_KEEP=12h
```

`CMA_SANDBOX_MAX_IDLE` sets how long a sandbox stays up after a turn and defaults to 1 minute. It concerns the running sandbox, while the first variable concerns the volume.

**Verdict.** Approve with the prune line deleted.